An annual Claude Team plan with 10 Standard seats costs $2,400 in Anthropic's billing example. The calculation is $20 × 10 seats × 12 months, and the full amount is due on January 1, the start date of the annual subscription. The example uses US prices and leaves out taxes, and prices and plans are subject to change at Anthropic's discretion.